IdP-managed auth is the generally available identity source for Enterprise-managed auth of Claude connectors on Team and Enterprise plans. It depends on single sign-on (SSO) being enabled in two places: on Claude and on the connector. With both in place, the organization's identity provider (IdP) signs the user in to the connector. The user's identity is inherited from the groups and roles that they already have in the identity provider.